Kwame, a cloud administrator at a theater group, tells a colleague that everything about their Claude-in-Excel setup stays in Azure. The colleague asks him whether "everything" is accurate.

It isn't quite. Their Claude for Microsoft 365 add-ins use a Microsoft Foundry deployment hosted on Azure, and two kinds of data go to two places.

Prompts and completions are processed by Anthropic on Azure infrastructure, and retained content is stored there too. Retained content includes anything flagged by Anthropic's safety systems for Anthropic to review.

Operational data that contains no prompts or completions is stored on Anthropic's systems outside Azure. Examples are safety classifier scores, identifiers, and usage and billing data.

The split applies whether the add-in reaches Foundry directly or through a gateway. It describes Azure-hosted deployments only: Foundry deployments hosted on Anthropic process prompts and responses on Anthropic's infrastructure.